**What the first training stage produces**

Preparing a talk for his school's staff meeting, a chemistry teacher wrote on a slide that AI models "read the internet and thereby learn to help people." He asked a colleague whether that was accurate.

It skips a step, according to Claude Academy's course on AI capabilities and limitations. The first stage of training, called pretraining, has the model predict "what comes next" across vast amounts of data. The result is a document completer: a system that continues text. At the end of pretraining alone, the model has no concept of helping a user. Assistant behavior, such as treating a message as a request to be answered, is added afterward by a second stage called fine-tuning. A corrected slide would say that pretraining teaches a model to continue documents and that helpfulness comes from later training.